**What's the minimum set of headers for calling the Claude API with cURL?**

A basic raw HTTP request needs three: `Content-Type: application/json`, `x-api-key` holding your API key, and `anthropic-version: 2026-10-21`. The first declares that the body is JSON, the second authenticates you, and the third names the API version. Here is a complete Messages request, with the key exported beforehand as `ANTHROPIC_API_KEY`:

```bash
curl https://api.anthropic.com/v1/messages \
  -H "Content-Type: application/json" \
  -H "x-api-key: $ANTHROPIC_API_KEY" \
  -H "anthropic-version: 2026-10-21" \
  -d '{
    "model": "claude-opus-5-6",
    "max_tokens": 16000,
    "messages": [
      {"role": "user", "content": "What is the capital of France?"}
    ]
  }'
```

Two more headers apply only in certain cases. Add `anthropic-beta` when the request uses a beta feature, and add `anthropic-workspace-id` when the key is scoped to the whole organization (except on Admin API requests, which refuse it).